Anyone looking for the agent's own tests in the harness code of anthropics/riv2025-long-horizon-coding-agent-demo will not find them committed there, because the agent writes them into the generated app on the `agent-runtime` branch. Two of the three testing layers in this archived Long-Horizon Coding Agent Demo are the agent's work: tests of the app it builds, and tests of the CDK infrastructure. The remaining layer belongs to the harness, the codebase that runs the agent, and consists of end-to-end Playwright smoke tests.